**Chat and Cowork unified: whom to ask**

**Chat and Cowork unified** is the setting that makes the unified Claude experience, with chat and Claude Cowork in one conversation, available on Team and Enterprise plans. A user on one of these plans who wants to know whether it is turned on for them should ask an Owner of the organization. On Enterprise plans, access can also depend on the user's role.